**`BetaManagedAgentsInjectionLocationParams`**

`BetaManagedAgentsInjectionLocationParams` is an object in the beta Claude API for Managed Agents vault credentials. It sets where in the outbound request the credential's secret value may be substituted for a placeholder. The object has two fields, both optional booleans. `body` substitutes when the placeholder appears in the request body, and `header` substitutes when the placeholder appears in a request header value.

```
body: optional boolean
header: optional boolean
```